One small commit made an escape-room hint bot on Claude Sonnet 5 far more expensive: the time left on the game clock now sits at the very top of its standing instructions. The `usage` fields show no cache reads at all.

Prompt caching depends on an unchanged prefix, and a line that varies at the start of the system prompt changes the prefix on every request. Anthropic's August 18, 2026 test on a 20-issue triage job, with Claude Sonnet 5 and the 5-minute cache, showed the size of the damage. A 25-token status line at the front read nothing from the cache and averaged $4.24 USD per run ($4.28 USD in a later re-run), more than the job cost with caching off. The fix is to move the clock line to the end of the newest user turn, after the last cache breakpoint, which averaged $0.59 USD.